# Glossary of identifiers in threshold compaction

Threshold compaction (beta) is the Claude Platform feature that summarizes older context automatically as a conversation grows. The names below appear in its requests, responses and events.

**`compact_20260112`** is the edit type that turns the feature on in the Messages API. It goes inside `context_management.edits`, and a request that omits it has not opted in. Managed Agents needs no such edit, since compaction is always on there and compacts the session's conversation history to fit the context window.

**Trigger** is the input-token count at which a Messages API compaction starts, written as `"trigger": {"type": "input_tokens", "value": 100000}`. Leaving it out gives the default of 150,000 input tokens. The value must be at least 50,000.

**`compaction` block** is the content block in a Messages API response that carries the generated summary.

**`content: null`** on a `compaction` block signals that no summary was written. It can occur when the request defines `tools` and the requested model, such as Claude Opus 5.6, calls a tool during the internal summarization step. This happens occasionally, not on every compaction.

**`instructions`** is the setting that holds a prompt for the summarization step. A prompt that explicitly tells the model not to call tools prevents the `content: null` outcome just described. A message thread doesn't accept this setting.

**`agent.thread_context_compacted`** is a Managed Agents event. One is emitted for each compaction of a session's conversation history, which lets an application see when the always-on behavior has run.